**Questions and answers: account requirements for the copilot-kit-ag-ui quickstart**

*What is this quickstart?*
It is a personal finance assistant chat app in the anthropics/claude-quickstarts repository, at `managed-agents/copilot-kit-ag-ui`. A Claude Managed Agent, hosted by Anthropic, answers through a CopilotKit chat interface.

*Which credentials does it accept?*
One of two will do: a set `ANTHROPIC_API_KEY`, or a profile created with `ant auth login`, a command of the `ant` CLI. The account behind them must have the Managed Agents beta.

*Does the org's data retention setting matter?*
Yes. The agent's model is `claude-fable-5`, and that model requires 30-day data retention on the org. An org under zero data retention cannot use it.

*How does an unmet requirement show up?*
It can surface at provisioning, when `ant apply` returns a 403 or a 404. These statuses have two possible causes in this quickstart: the org has no Managed Agents beta access, or the model is unavailable under the org's data retention policy.

*Can Claude Code handle the setup?*
The quickstart's CLAUDE.md project file covers that case. When a user asks to be walked through setting up the demo, it tells Claude Code to take the steps one by one, run the commands for the user where it can, and check every result before going further. Credentials are the second step in that walkthrough, ahead of installing and provisioning.